**While running `/setup-bedrock` in Claude Code I got `Timed out after 60s waiting for AWS`. I figured timeouts only applied to real requests, not the setup wizard?**

The wizard is time-limited too. Claude Code's Amazon Bedrock setup wizard uses the same limit as AWS credential chain resolution, 60 seconds by default, in two places: on each AWS call it makes while verifying your credentials, and on the credential lookup that precedes each model check. Your message appears when a check during credential verification runs past that limit. The exception is authenticating with an Amazon Bedrock API key, where the wizard doesn't apply it. `CLAUDE_CODE_AWS_CHAIN_RESOLVE_TIMEOUT_MS`, in milliseconds, is the variable that raises the chain resolution limit.